Jonas, a mechanical engineer working on ski-lift seat frames, pushes a tube wall down to a very thin value at one end of his range. Three of his versions fail to rebuild, and he fears the tool is broken and the whole run is lost.

Neither is the case. The design-space-explore skill in the Claude for Manufacturing plugin, which generates CAD variants of an existing Autodesk Fusion model, treats a failed regeneration as expected, not as a bug. Its reasoning is that geometry that self-intersects, or a feature that fails to rebuild at a range extreme, happens routinely. A failure does not abort the batch, so the remaining variants are still generated. Each failure is reported per variant along with what failed. Jonas's three failed variants also stay in the handoff manifest and are never dropped.